Long practice sessions in a piano-coaching agent pile up old tool results, and the developer's plan to cut Claude API spend includes pruning earlier turns in his own code and slimming the tool list. He has already fetched the Pricing page and the cost guide.

One more reference is now required: Anthropic's Preserved thinking page. It must be consulted whenever a cost plan includes a lever that edits conversation history, `system` or `tools`, and his plan touches two of the three. That page governs which history edits are valid. The client-side prune recipes in the cost guide and the cost cookbook do not account for it.

Two effects are at stake. Every context edit breaks the prompt cache from that point, and on models that run the preserved-thinking check, a client-side edit of earlier turns also invalidates later thinking.